**Why does the GitHub Actions issuer registration for Claude contain no keys at all? It looks incomplete.**

The registration is complete, and it has no keys because it uses discovery mode:

```json
{
  "name": "github-actions",
  "issuer_url": "https://token.actions.githubusercontent.com",
  "jwks": { "type": "discovery" }
}
```

GitHub publishes its OIDC discovery document and its JWKS (the set of keys for its signed tokens) publicly. That makes discovery the right mode for this federation issuer in Workload Identity Federation. It also takes care of rotation: when GitHub rotates its signing keys, Anthropic refreshes them automatically. The same three values apply whether you enter them in the Claude Console wizard or send them to the Admin API.